One deal can depart from a practice's usual positions: a client might require a 24-month limitation-of-liability cap where the house standard is 12, a counterparty who is a strategic partner might call for a relationship-preserving tone, or English law might have to govern in place of Delaware law. These are the illustrative examples that Anthropic's corporate-legal plugin (claude-for-legal repository) gives for deviations from the practice-level playbook that hold for a single matter and no other. The matter-workspace skill records them in `matter.md` under `## Matter-specific overrides`.